**Q: Our support team is happy to answer Safety Cases for customers. Does that work when the customer holds the bucket?**

It doesn't. Under Enterprise Frontier Safeguards (EFS) on Claude Platform, when your customer holds their own Amazon S3 or Google Cloud Storage bucket, your company can't respond to a Safety Case on their behalf. Anthropic doesn't notify the customer of one either.

That leaves two jobs with the customer. They set up alerts for new files, and they answer with a response file. On Google Cloud Storage, the response file goes in the customer's own folders. Tell them this during setup, along with the timing: a Safety Case has a 7-day response period, and a customer who needs longer tells you before it ends.